**What format does a Claude Security patch review end in?**

The patch review brief of the Claude Security plugin for Claude Code tells the reviewer to finish its reply with one numbered line for each concrete attack path it finds, followed by a last line giving the count:

```
1 | <kind> | <the request and the code it reaches>
PATHS: <how many>
```

Each numbered line has three fields separated by `|`: the number, a one-word kind (`opened`, `still_reachable` or `set_aside`), and the request together with the code it reaches. A route that the reviewer checked and found closed is not an attack path, so it gets no line. The `PATHS:` line is left out only when the `STAGED` command was refused before the script ran.